The deprecation and retirement schedule of a Claude model is set per model ID. Every ID has its own distinct schedule, and the format of the ID makes no difference to that rule. A dated ID from before the 4.6 generation, such as `claude-haiku-4-5-20251001`, has one, and so does a dateless ID from the 4.6 generation or later, such as `claude-sonnet-4-6`.